Members who connect a tunneled MCP server in Claude Enterprise sign in with their browsers, so the sign-in page needs an `https://` address that those browsers can open. A public host qualifies, and so does one on the corporate network that the device is on. Anything under `tunnel.anthropic.com` is ruled out. Write the URL with the exact host and port the browsers use, such as `https://sso.example.corp/authorize`, and put it in the **Authorization endpoint** field of the connector's **Tunnel OAuth configuration** setting.